`invitee_user_id` and `role` are two fields of the `claude_artifact_invite_accepted` activity in the Compliance API activity feed (`GET /v1/compliance/activities`). That activity records someone outside the organization accepting an invitation to a Claude artifact. `invitee_user_id` is the tagged user ID of the outside account that accepted, and `role` is the access level that the invitation grants, such as `reader`. Both fields are strings.